**I assumed network restrictions on sandboxes stick once applied. We switched on the egress gateway after upgrading self-hosted Claude Managed Agents, so it carries through a rollback, right?**

It doesn't carry over by itself. A rollback runs on the configuration files from before the upgrade, and in those the gateway was off. Unless you turn the egress gateway on in the old files as well, your sandboxes regain the network access they had earlier. The old files are the old values files on Kubernetes, or those in the old Compose directory on Docker Compose. TLS for the gateway is a separate matter: if you added it after the upgrade, undo it while the new release is still running.